Losing an open request is possible when you have asked Anthropic to review a connector for sign-up from your connector, the beta feature that adds a **Continue with Claude** dialog box for people adding the connector in Claude. The request gets canceled, and its connectors go back to **Test link only** or **Not approved**. The event that does this is a change to the live server's OAuth app that started the app's own review.